**Q: Writing integration tests for a Claude Managed Agents client. How many times should I expect each event I send to show up on the stream?**

The count depends on the type, and `processed_at` (the ISO 8601 time when processing finished) shows which phase you're seeing.

| Event sent | What the stream shows |
|---|---|
| `user.message`, `user.interrupt` | Two sightings: queued with `processed_at` null, then processed with a timestamp |
| `user.define_outcome`, `user.custom_tool_result`, `user.tool_result` | No queued phase: processed on receipt, echoed with the timestamp already set |
| `user.interrupt` sent while the session is paused at its budget | Nothing: accepted, ignored, never seen |

An assertion that every sent event starts with `null` will therefore fail for the second row, and one that waits for an echo has nothing to match in the third.